A company that wants a retroactive look at a working relationship already under way, or advice on fixing a misclassification that has already happened, will not get either from this tool. Both fall outside its scope because it covers proposed engagements only, analyzed before they begin. The tool is the `worker-classification` skill, invoked as `/employment-legal:worker-classification`, in the employment-legal plugin of Anthropic's claude-for-legal GitHub repository.